**We uploaded `no_violation` for a Safety Case, then a second reviewer disagreed. Can we just overwrite the file?**

Only if Anthropic hasn't yet read a valid response. In Enterprise Frontier Safeguards (beta), Anthropic counts the first valid response file that it reads for a Safety Case, and you can't change it afterward. Up to that point, you can replace the file in `review-responses/`.

Check the replacement against the validity rules yourself, since Anthropic doesn't tell you when a file is invalid. It looks at `review-responses/` on a schedule, so allow a day. If the Safety Case file's `status.type` is still `open` a day after your write, recheck the file and replace it.